**Q: Our team uses the Claude API internally and also serves paying customers with it. Where do the user profiles go, and do we need one for ourselves?**

Create them in the organization that handles your end customers' traffic. User profiles are how Anthropic distinguishes each end customer's requests on Claude Platform, so they are for those customers, and your own usage doesn't need one. Whether your internal usage should sit in a separate organization is a different question. Your Anthropic account team can answer it, and if you have no account team, ask [Anthropic support](https://support.claude.com/en/articles/9015913-how-to-get-support).